`api_key` is an optional argument of the Anthropic Python SDK's client, reserved for cases in which a specific key must be injected. It is not the preferred route for local development against the Claude API. There, the advice is to avoid hardcoding a key and to build the client with no arguments, letting it resolve credentials from the environment.

```python
import anthropic

client = anthropic.Anthropic()  # preferred for local development

client = anthropic.Anthropic(api_key="your-api-key")  # only to inject a specific key
```